**Where in my RAG pipeline does Claude come in for contextual retrieval? At query time?**

No, it happens earlier, as preprocessing before the chunks are inserted into your retriever database. In contextual retrieval, you take one chunk at a time along with the original source document and send both to Claude, with a prompt that asks it to add context. Claude replies with a short snippet that "situates" the chunk, meaning it describes how that piece fits within the larger document. You repeat this for every chunk. Only after that step do the chunks go into the retriever that your RAG (retrieval-augmented generation) pipeline searches.